**Choosing a Mobile app restriction option for Claude: a decision guide**

The Mobile app restriction setting determines whether members of a Team or Enterprise organization can reach it from the Claude mobile apps. The three questions below lead to a choice.

**1. Which option is already in place?**
Organizations begin at No restriction. The exception is an organization that enables HIPAA for the first time starting December 2, which begins at Block all mobile apps.

**2. How much mobile app access should members have?**

| Option | Effect on the Claude mobile apps | Conditions |
|---|---|---|
| No restriction | Access from the apps is not limited | Usual starting value |
| Block unmanaged apps | Only Claude for Intune is allowed | Claude for Intune is for iOS, on Enterprise plans that have set it up |
| Block all mobile apps | The mobile apps are blocked | Starting value for first-time HIPAA enablement starting December 2 |

These three are the full set of options. Before selecting Block unmanaged apps, an owner should check whether the organization is on Enterprise and has set up Claude for Intune, since that iOS app is the only one the option permits.

**3. Should the rule vary by role?**
On Enterprise, the restriction can also be set for each custom role. An Enterprise organization that wants different mobile app access for different custom roles can configure the setting at that level.